**The email to send before any AWS work**

A hotel concierge-assistant company is ready to let hotel groups run requests without storage on Amazon Bedrock. The engineer's checklist begins with a console login, and one of the two planned AWS accounts serves Claude Fable.

The first item belongs elsewhere: setting up zero data retention (ZDR) for end customers starts with a message to the Anthropic account team. It should contain two pieces of information and two questions:

* the AWS accounts that the company plans to use
* which of those accounts serve Claude Fable
* whether the company can offer ZDR
* whether terms it accepted earlier cover this

The Claude Fable account has a hard dependency on the reply. The engineer must wait for the account team's answer before opting that account in. Its retention mode also stays unchanged later, because the mode `none` can block Claude Fable.